Someone new to a genealogy-research app is asked to write a parser for Claude usage reports, and her first test request returns only one row for all of September.

That is the expected result from the Usage and Cost Analytics API (beta) when a request has neither `group_by[]` nor `time_bucket_width`: a single total for the whole range. Listing dimensions in `group_by[]`, five at most, produces one row for each combination of them.

Whatever the grouping, her parser meets three parts in a row. `starting_at` and `ending_at` state the period. `group` contains every dimension. The metrics sit in `usage`, or in `cost` on `GET /v1/organizations/analytics/cost`. With the Python SDK:

```python
import anthropic

client = anthropic.Anthropic()

rows = client.beta.organization.analytics.usage.list(
    starting_at="2026-09-01T00:00:00Z",
    ending_at="2026-10-01T00:00:00Z",
    group_by=["model", "service_tier"],
)

for row in rows:
    print(row.starting_at, row.group.model, row.group.service_tier, row.usage.total_tokens)
```